The use-case-triage skill in the ai-governance-legal plugin (Anthropic's claude-for-legal repository) instructs Claude to end with a next-steps decision tree, as defined in the `## Outputs` section of CLAUDE.md. The options are to be customized to what the skill just produced. Five default branches exist: draft the X, escalate, get more facts, watch and wait, and something else. The skill calls them "a starting point, not a lock-in" and states, "The tree is the output; the lawyer picks."